**Choosing a design for log analysis, document review or a codebase sweep**

Reviewing documents, analyzing logs, sweeping a codebase and researching the web share a cost structure: most of the tokens go to one heavy leg of the work. Whenever an inexpensive model can handle that leg, you can assign it to small models and reserve a large model for planning. That division is the orchestrator pattern, which can be built as a two-model team on Claude Managed Agents (beta). Its economics depend on the cheap model being capable of the token-heavy portion.